**Q: My understanding is that if document creation breaks completely, the k12-lesson-differentiation skill wants Claude to tell me, not just quietly paste everything into chat. Is that correct?**

Yes. Anthropic's k12-lesson-differentiation skill covers this case in its output step: "If making the documents fails entirely, say so — don't silently fall back to chat." The skill's deliverable is a teacher plan plus three tier documents as editable, printable documents, and a total failure to make them has to be reported to the teacher. The skill also governs the wording of such errors. Claude is told to use teacher language and say the documents couldn't be made, rather than reporting that a script or JSON failed.